Over months on one project, Noor has let Claude Code accumulate many memory notes. She suspects the index of those notes has grown too long and wants to be told when that happens instead of losing entries without notice.

The index is the MEMORY.md file, and it has a read limit. Two releases changed how Claude Code handles going over it:

- Claude Code 2.1.210 made memory writes that leave a MEMORY.md index over its read limit produce an explicit error instead of silent truncation.
- Claude Code 2.1.211 changed the memory index over-limit warning to measure only loaded content, excluding frontmatter and HTML comments.

On 2.1.211 or later, Noor sees an error when a write leaves the index over the limit. The frontmatter and HTML comments in her file no longer count toward the warning, so the loaded content is what she trims.